**Question.** A Skill under review links to what it calls our ticketing API. Why does a URL matter so much, and how do I check I haven't missed others?

**Answer.** Network access is a potential data exfiltration vector, so enterprise vetting of Agent Skills rates URLs, API endpoints, and `fetch`, `curl`, or `requests` calls as High concern.

Search the scripts and the instructions, since either can contain network access. The patterns to look for are `http`, `requests.get`, `urllib`, `curl`, and `fetch`:

```bash
grep -rnE 'http|requests\.get|urllib|curl|fetch' my-skill/
```

Then confirm destinations. For every external URL the Skill references, verify that it points to the domain you expect, including the one labeled as your ticketing API.